Students who meet ethically complex situations while working with AI need something to help them find their way. The AI Fluency for Students course on Claude Academy points, in its fifth lesson, to an aid that individuals develop for themselves. Among that lesson's key takeaways, the thing said to help with navigating ethical complexities is a personal commitment to responsible AI use.